The Taskaid connector for Claude, which opens the Taskaid task management and day planning workspace to Claude, provides eight tools:

```
save_comment
save_list
save_plan
save_task
search_tasks
view_lists
view_plan
view_task
```

Four of the names begin with `save_`, three begin with `view_` and one begins with `search_`. None of the eight deletes anything, though a save can replace a note or a day's plan.